# How to Edit a Grafana Dashboard and Roll It Back

These steps use Grafana HTTP API endpoints as documented in the grafana-api skill of Anthropic's claude-tag-plugins repository.

**1. Find the dashboard.** Call `GET /api/search` with `type=dash-db` to search dashboards (`dash-folder` searches folders). Narrow the results with `query`, `starred` or `dashboardUIDs`; `tag` and `folderUIDs` can each be repeated. Page through results with `limit`, which can be at most 5000, and `page`. The `sort` parameter accepts `alpha-asc` or `alpha-desc`, and `GET /api/search/sorting` lists the available sort options.

**2. Read it.** `GET /api/dashboards/uid/{uid}` returns the full dashboard JSON under `.dashboard`, and `.meta` holds the folder, permissions and version. Sending `DELETE` to this same path deletes the dashboard.

**3. Save the change.** `POST /api/dashboards/db` handles both creation and updates:

```
{"dashboard":{...},"folderUid":"...","overwrite":bool,"message":"..."}
```

For an update, the `dashboard` object must hold the existing `uid` and the current `version`. A successful call returns `id`, `uid`, `url`, `status` and `version`. HTTP `412` signals a version conflict.

**4. Inspect the history.** `GET /api/dashboards/uid/{uid}/versions` lists past versions and takes `limit` and `start`. The complete JSON of a single version comes from `GET /api/dashboards/uid/{uid}/versions/{ver}`.

**5. Restore an earlier version.** Send `POST /api/dashboards/uid/{uid}/restore` with the version number:

```
{"version": N}
```

The skill's reference notes that the restore endpoint exists in Grafana's source code but does not appear on the public Dashboard Versions docs page.